A parking garage operator runs its rate-setting tool server in one building and the gateway that receives Claude's requests in another, joined by a shared campus network. The developer assumed that the encryption ran all the way to the tool server.

In a Claude Enterprise MCP tunnel, it stops earlier. The TLS session covers only the hop from Anthropic to your proxy. The proxy decrypts each request and forwards it along a route to the MCP server, and the route's scheme decides what happens on that last hop:

| Route | Proxy to MCP server |
| --- | --- |
| `http://` | Unencrypted |
| `https://` | Encrypted past the proxy |

To encrypt the stretch between the two buildings, use an `https://` route. These routes need a certificate authority (CA) setting in the proxy settings, so configure that as well.